Samir built an internal server of helper prompts and tools for his team and registered it in Claude Code under the name `anthropic-skills`. Claude calls its tools without trouble, yet none of its prompts show up when he types `/`. He has started debugging the server code.

The name is the cause. Claude Code normally turns the prompts of a Model Context Protocol (MCP) server into commands, listed as `/servername:promptname (MCP)`. It reserves `anthropic-skills` for skills synced from claude.ai, so prompts from an MCP server with that name don't appear. The server's tools keep working, which explains the partial symptom.

The fix is to rename the server in his MCP configuration, for example to `team-helpers`. Under the new name, Claude Code lists the server's prompts.